Upgrading a podcast tagging service from Claude Opus 5 to Claude Opus 5.6 broke it immediately: each Claude API request came back with a 400 error. Changing the thinking settings made no difference. The service had always required a call to its `save_tags` tool.

That requirement is forced tool use, meaning `tool_choice` of type `tool` or `any`. These models return a 400 error for both types, whatever the thinking settings:

- Claude Fable 5.2 and Claude Fable 5.1
- Claude Mythos 5.2 and Claude Mythos 5.1
- Claude Opus 5.6 and Claude Opus 5.5
- Claude Sonnet 5.6 and Claude Sonnet 5.5

Other models accept it. On a listed model, the developer needs an alternative: leave `tool_choice` on `auto` and ask for `save_tags` in a `user` message. Claude might still answer without the tool, so the code checks the response for a `tool_use` block.